**Zoom Video SDK sessions that need no recording consent**

Not every session in the Zoom Video SDK for Windows requires consent for cloud recording. When consent is not required, the application receives a NULL consent handler, which the Zoom plugin's guide (anthropics/knowledge-work-plugins) describes as normal. Its example code calls `accept()` or `decline()` only after a check on the pointer, as in this automatic acceptance:

```cpp
if (handler) {
    // Automatically accept recording consent
    // In production, you may want to prompt the user
    handler->accept();
    std::cout << "Recording consent accepted" << std::endl;
}
```

The pointer being tested is the `IZoomVideoSDKRecordingConsentHandler*` delivered by the `onCloudRecordingStatus` callback.